**Allow plugin-listed web requests** and **Use the internet while making files** are two settings to check when setting up Claude Science, Claude's set of research plugins and interactive viewers. The first lets Claude look things up on the websites that the plugins list, and the plugins are limited without it. The second lets Claude install packages. Claude also needs the second setting in order to reach those plugin-listed websites.